Two-layer authentication, a token for a gateway and a key for the Claude API behind it, takes one change on each side in Python SDK v2 and TypeScript SDK v1. On the gateway, strip `Authorization` before passing the request on, so that the API receives a single credential. On the client, Python pairs `auth_token` with `X-Api-Key` in `default_headers`. TypeScript pairs `authToken` with `X-Api-Key` in `defaultHeaders`:

```typescript
const client = new Anthropic({
  authToken,
  defaultHeaders: { "X-Api-Key": apiKey }
});
```